Plan mode, the Claude Code permission mode labeled **Plan**, is restored when you resume a conversation that ended in it. This requires Claude Code v2.1.246 or later. The VS Code extension has exceptions: in some setups, such as one with `claudeCode.claudeProcessWrapper` configured, restoration happens only if you switched to plan mode in extension version 2.1.335 or later. If plan mode is off after you resume and you want to keep planning, switch the permission mode to **Plan** before you send your next message.